**Q: Claude Code install command on Alpine dies with `not found`. Why?**

Alpine Linux doesn't include `bash` or `curl` by default, and the Claude Code install command requires both, so it fails with a `not found` error until they are present. Install them first, then run the installer again:

```bash
apk add bash curl
curl -fsSL https://claude.ai/install.sh | bash
```

The requirements hold on Alpine and on other musl-based distributions, and there are two of them. The install command needs `bash` and `curl`, while Claude Code itself needs either `bash` or `zsh` to run. The `apk add` line is the Alpine example for getting the required packages.